After a Claude Enterprise organization successfully writes an RBAC Group's Claude Code managed settings through the beta Claude Code Managed Settings API, the response shows the group's ID in `rbac_group_id`, its status in `rbac_group_status` (for example `{"type": "active"}`), the document in `settings`, and two timestamps, `created_at` and `updated_at`. The `type` field reads `claude_code_rbac_group_managed_settings`. In the Claude API, this return value of the Set RBAC Group Claude Code Managed Settings endpoint is a `BetaClaudeCodeRBACGroupManagedSettings` object.